`mcp_session.initialize()` and `mcp_session.list_tools()` are called, in that order, by both Python programs that wrap a Model Context Protocol (MCP) server for Claude Managed Agents (beta). The declaration script uses the listing to define custom tools on the agent, and the self-hosted worker uses it to build the tools it serves. Both point at the same server.

```python
await mcp_session.initialize()
listed = await mcp_session.list_tools()
```

A server may paginate its tool list. In that case, declare the tools from every page and have the worker list those same pages.